An amateur astronomy app plans observing nights through a streamed chat. Its developer added a watchdog that kills the connection after 15 silent seconds, and now some sessions die just when the assistant seeks input from a stronger model.

The silence is normal for the advisor tool (beta, header `advisor-tool-2026-03-01`). When the executor model, which writes the reply, calls the advisor model, the advisor's work is not streamed. All that arrives meanwhile are standard SSE (server-sent events) `ping` keepalives, roughly every 30 seconds, so a 15-second cutoff can fire on a healthy request. Requiring a ping is also a mistake, because a short advisor call may complete without any.

Have the watchdog treat the stretch after the `server_tool_use` block named `advisor` closes as an expected wait. It ends when the `advisor_tool_result` block arrives and executor output continues.